**`status`, `setup_template_version` and `user_profile_id` in an External Storage (Claude API, beta)**

`status`, `setup_template_version` and `user_profile_id` are three fields in Anthropic's example response for Get External Storage, the beta endpoint that returns one bucket record as a `BetaExternalStorage` object. In that example, `status` is an object with a `type` field, `setup_template_version` is a string, and `user_profile_id` holds `uprof_01SDCCSbTxrXDpWc1phhtcfK`.

```json
{
  "setup_template_version": "2",
  "status": {
    "type": "pending_configuration"
  },
  "user_profile_id": "uprof_01SDCCSbTxrXDpWc1phhtcfK"
}
```